**Q: I'm writing the handler that answers polls for MCP tasks. Is returning the status enough, with the output fetched some other way?**

The poll response itself delivers the output. In the MCP Tasks extension, clients poll with `tasks/get`, and your server returns the current task state on every such call. What accompanies the status depends on where the task stands:

- On `completed`, include the `result` field, containing what the original request would have returned synchronously.
- On `failed`, include the `error` field, containing the JSON-RPC error.

Both statuses are terminal, so the state no longer changes after that. While a task is `input_required`, the `tasks/get` response also includes the `inputRequests` map, which tells the client what input the server needs.